A paralegal whose firm is on a Claude Enterprise plan compares screens with a friend on a Max plan. The panel where Claude sits beside web pages looks different for each of them, and only the friend's conversations appear in Claude Cowork history.

The difference comes from how the Claude in Chrome side panel runs on each plan. It runs as a Claude Cowork session on Max, Ultra, and Team plans, and on Pro plans as the rollout reaches each user. Enterprise plans need a step first: an owner or admin must enable both Claude in Chrome and Cowork in the cloud for the organization.

Until both are on, Enterprise users get the classic side panel, which is what the paralegal is seeing. Contacting the firm's admin is the way to get the Cowork version.